About half of an advisor's bill was recovered through lower executor spending in Anthropic's August 2026 runs of its internal agentic-coding benchmark. Against $2.47 USD per attempt in consultations, the working model saved $1.26 USD relative to running alone at its default effort. No configuration measured by then was more accurate, and the price was $6.21 USD per attempt. The setup was a Claude Opus 5 executor advised by Claude Fable 5.1 in a pre-release snapshot.